doc-extract, in the Claude for Healthcare plugin, decides a file's format from its extension. When a file has no useful extension, as happens with downloaded EHR (electronic health record) attachments, the caller passes `--content-type` with a MIME type such as `application/pdf`:

```bash
bun <this skill dir>/scripts/extract.ts <input-file> --content-type application/pdf
```

The liteparse extractor refuses files without an extension, so PDFs supplied this way are processed by the `pdftotext` fallback.